**Custom request headers: limit, storage and reset behavior**

**Custom request headers** let Claude Enterprise Inference hooks attach as many as 16 static headers to every verdict request, giving the AI security server a way to authenticate the caller. Values are stored encrypted and are never displayed again; after a save, just the header names are visible. Because of this, any header change can be saved only by re-entering all of the values. A new endpoint URL wipes the stored values so that credentials never travel to a different destination.